**Go developer here. Blog posts keep mentioning `tool_choice` for Claude, but what's it called in my SDK, and what are the settings?**

In the Go and C# SDKs the Claude Messages API parameter `tool_choice` is named `ToolChoice`, and in Java and PHP it is `toolChoice`. It takes four options:

- `auto` leaves the decision about calling a tool to Claude.
- `any` requires a tool call, with Claude selecting the tool.
- `tool` requires a call to the one tool you name.
- `none` blocks tool calls.

`any` and `tool` are forced tool use. Both return a 400 error on Claude Fable 5.2 and 5.1, Claude Mythos 5.2 and 5.1, Claude Opus 5.6 and 5.5, and Claude Sonnet 5.6 and 5.5. On other models they return an error with manual extended thinking.